A delivery attempt is one POST of a Claude Managed Agents webhook event to one endpoint, and Anthropic makes at most three of them per endpoint per event. The attempts are separated by jittered exponential backoff of between 5 and 120 seconds. A response that triggers auto-disable, such as a `3xx`, is never retried. When the last attempt fails, the event is dropped: it is not queued for later, and no signal tells you that it was lost.